To see which ranges an organization's IP allowlist holds, which version of the list is stored, and whether the allowlist is on, one read of the Claude Admin API (beta) is enough. It returns an object like this:

```json
{
  "type": "ip_allowlist",
  "ip_ranges": ["198.51.100.0/24", "203.0.113.0/24"],
  "ip_ranges_version": "09b7842f4c2732d8848f1d4c2fa72b037903aaa8568c48d3db55a3c7bed395a8",
  "enforcement": {
    "type": "enabled",
    "admin_access": { "type": "any_address" }
  }
}
```

The Python SDK call is `client.beta.organization.ip_allowlist.retrieve()`, which sends `GET /v1/organizations/ip_allowlist`.